**On Monday Claude wrote a cleaned CSV using the code execution tool. A colleague wants follow-up work on it the following week. How long does that environment stick around?**

Containers for the Claude API's code execution tool persist for 30 days, so a gap of about a week falls inside the window. They can also be reused across requests, which maintains state such as files. To reuse one, extract `container.id` from a response and pass it as `container` on the later request. Hold on to the last ID you received, because a later response may have no `container`. Reuse also keeps Python variables when you use programmatic tool calling.